A theme park operator keeps a one-page record for every service behind its queue-time chatbot, with fields for release stage and governing terms. The developer wants the chatbot's stored Claude prompts and responses held in the operator's own cloud account and is unsure what to enter for that capability.

The capability is Enterprise Frontier Safeguards (EFS). For release stage, the entry is beta. For governing terms, EFS is made available under the agreement that the organization has with Anthropic. Examples of such an agreement are:

* the Internal use only terms
* the [Commercial Terms of Service](https://www.anthropic.com/legal/commercial-terms)
* the [Service Specific Terms](https://www.anthropic.com/legal/service-specific-terms)

These three are examples, so the developer should fill in the field from the operator's actual agreement with Anthropic.